An allow entry in a Claude Tag Bundle is a domain entry that lets matching requests through, and by default it limits its hosts to `GET`, `HEAD` and `OPTIONS`. That default can remove access in an Anthropic-hosted environment. Requests that previously worked only because the environment allowed them may now be refused. A `POST` to one of the entry's hosts fails unless another allow entry or a credential matches it. Claude Enterprise organizations add these entries with the Claude Tag API, which is in beta.